**Catching destructive tool calls before they run in Claude Code**

Mass deletion of files, exfiltration of sensitive data and execution of malicious code are the kinds of potentially destructive action that Anthropic wants screened when Claude Code works with fewer human approvals. The screening happens ahead of execution: every tool call is looked over by a classifier first. This pre-run check is part of auto mode, the permissions mode in which Claude decides on permissions for the user.